After trying a newer Claude model on a podcast-transcript summarizer, a developer notices that identical transcripts now register more tokens than they did on Claude Sonnet 4.6. His token-based dashboard marks the upgrade as a cost increase.

The dashboard uses the wrong unit. The same text costs about 30% more tokens on Claude 4.7 and later models, so a per-token comparison makes the newer models look more expensive by construction. The fair measure is cost per solved task: total spend, failed attempts included, divided by the number of tasks completed successfully.

That measure can point the other way. On Anthropic's SWE-bench Pro coding subset, moving from Claude Sonnet 4.6 to Claude Sonnet 5 at default effort cost 16% less per solved task and scored 5 more points. For the summarizer, he should define what an acceptable summary is, run the same transcripts through both models, and compare dollars per accepted summary.